**Why only one early `hook_progress` message appears**

A `SessionStart` or `Setup` hook can emit many `hook_progress` messages while a pre-warmed Claude Code subprocess is still initializing, yet a TypeScript Agent SDK application sees just one from before the handshake. It is the newest, and it contains all the output the hook has produced up to then. That message, the hook's `hook_started` message, and any other pre-handshake output stay back until the application calls `.query()` on its `WarmQuery` and loops over the result. The function that does this holding is `startup()`.

```typescript
import { startup } from "@anthropic-ai/claude-agent-sdk";

const warm = await startup(); // early messages are held
for await (const message of warm.query("Hello")) {
  console.log(message);
}
```